**I was poking around the Claude marketplace and found Corporate Legal. Is it one big tool, or does it come with separate pieces? What are they called?**

It comes in separate pieces. The listing for the Corporate Legal plugin shows seven components under "What's included": ai-tool-handoff, board-minutes, closing-checklist, cold-start-interview, customize, deal-team-summary and dataroom-watcher. By the listing's descriptions, ai-tool-handoff passes clause extraction to a bulk-review tool, board-minutes drafts meeting minutes, and closing-checklist shows what is blocking a close. The cold-start-interview component runs a house interview or gathers context for a deal, while customize changes one part of the practice profile. Finally, deal-team-summary produces diligence briefings and dataroom-watcher monitors the virtual data room.